Ruby developers choosing which text Claude's thinking blocks hold will meet two spellings of one Claude Messages API setting, depending on how they build the `thinking` field. A plain hash uses `display:`, matching the API field name. With the typed Ruby class, the name gains an underscore at the end and becomes `display_`. The hash form looks like this:

```ruby
{type: "adaptive", display: "omitted"}
```